**Decoded my Google identity token after a failed Claude API exchange. I see `iss`, `aud` and `sub`, but no service account address anywhere. Is the account misconfigured?**

The likelier problem is how the token was requested. A missing `email` claim is the most common Google Cloud-side cause of a failed Workload Identity Federation exchange, since the recommended federation rule matches on `email` as well as `sub`. Add `format=full` to the metadata server request so that the token includes the claim:

```text
GET http://metadata.google.internal/computeMetadata/v1/instance/service-accounts/default/identity?audience=https://api.anthropic.com&format=full
Metadata-Flavor: Google
```

Decode the new token, check that `email` equals the address in your rule, and retry the exchange at `POST /v1/oauth/token`.